An audit of a Claude prompt for cost has an order: redundant actions first, word count second. The order rests on a benchmark measurement in which two action-triggering instructions, "verify twice" and "be maximally thorough", together cost roughly twice as much as all the other measured cost-adding patterns combined. An action-triggering instruction is one that leads to additional work such as lookups or tool calls. Trimming words comes after such lines have been found.